skill-creator is a skill for making and checking other skills. It is built into Claude.ai and is available for Claude Code. Given a description, it can generate a skill, and it can also review a skill and give recommendations. Anthropic's Complete Guide to Building Skills for Claude suggests the request "Help me build a skill using skill-creator" for building, and "Review this skill and suggest improvements" for validation.